**Deciding whether paid speed fits a workload**

Whether paying for faster output helps a Claude API application depends on which part of a request gets quicker, which charges the price multiplier covers, and whether the application uses something incompatible. The size of the gain shows only when the developer times their own workload. These lookups and that measurement come before turning on fast mode through the `speed` field.